**Q: What is a "prompt" in MCP terms? Is it just whatever the user types into the chat?**

In the Model Context Protocol (MCP), the word has a more specific meaning. A prompt defines a set of user and assistant messages that MCP clients can use. It is written ahead of time and defined on the MCP server, rather than typed fresh by the person chatting. A client can list the prompts a server offers and request one at any time, supplying arguments for its variables. What comes back is formatted messages ready for the AI model. A "format" prompt, for example, can combine formatting instructions with a document ID such as `plan.md` that the client supplies.